**Q: Slack worked with Claude's enterprise-managed authorization from day one, didn't it?**

It didn't. At the June 18, 2026 launch of Claude's enterprise-managed authorization, Anthropic listed Slack as coming soon. The MCP (Model Context Protocol) providers supported at launch were Asana, Atlassian, Canva, Figma, Granola, Linear, and Supabase. On the identity side, Okta was the supported identity provider at launch, and Anthropic described support for additional identity providers as coming soon. Slack support was announced later, in Anthropic's update of August 24, 2026.